`anthropic.APIConnectionError`, the Python SDK's branch for Claude API errors with no response, might not catch a connection that drops in mid-stream. No error event (an error that the API sends inside the stream) arrives in that case either. A dropped connection is one of two ways that a stream can fail apart from error events. The other is a request that fails before the stream starts, which raises the normal SDK errors by error code, HTTP status or connection failure.